**Request review: a cooking widget for Claude for Android**

A user plans to send Claude this request for a custom home screen widget, a beta feature on the Pro, Max, and Ultra plans:

> "Make a small widget with a timer that rings, a place to paste whole recipes, and data from a recipe website that refreshes every minute. Use big text."

Here is how each part compares with what widgets do.

**"A timer that rings."** A widget can have a timer or reminder, but it won't ring and won't send a notification.

**"Paste whole recipes."** Widgets that take text accept up to 500 characters at a time. Text arrives through a sheet that the Claude app shows or through "Send to widget" in another app's share or text menu. The sheet states whether it goes to Claude, a connected app, or an allowed site. Passwords, verification codes, and other sensitive details should stay out.

**"Refreshes every minute."** The usual interval for loading new data is 15 to 60 minutes, whether or not the screen is on. It stretches when the phone sits unused. Under Battery Saver, updates happen only when the user taps a widget button or opens Claude.

**"From a recipe website."** Following the site's terms is the user's responsibility, and that includes any limits on automated access. For some sites that ask for a credit, the widget's page names where the data came from.

**"Small" with "big text."** Widget text grows with the device's font size only where it has room. Asking Claude for larger text is one fix, and a larger widget is another: touch and hold it, then drag its edges.